An agent that reviews overdue tool rentals for a hardware store has always waited for a clerk to tell it what to do. The developer is moving it to a timetable and wonders where the instruction comes from once the clerk is out of the loop.

With a scheduled deployment in Claude Managed Agents (beta), the instruction lives in the deployment's initial events. At least one is required, and it starts the work of every session the deployment launches. The type can be `user.message` or `user.define_outcome`. In the Python SDK, a message is passed like this:

```python
initial_events=[
    {
        "type": "user.message",
        "content": [{"type": "text", "text": "Review overdue rentals."}],
    },
],
```

A developer who uses `ant apply` writes a deployment file instead. There, the text below the file's frontmatter becomes that `user.message`.